Quillit, Civicom's product for qualitative market research, uses Claude for two features that work at different scales, as described in Anthropic's case study. Conversation threading allows researchers to explore specific insights. The research overview provides a bird's-eye view of all research questions and responses across all of the interviews.